Tag leakage on Claude Opus 5 means that `<thinking>` tags or other internal XML tags end up in the visible response. It can occur when thinking is disabled. Two prompt decisions influence it. A system prompt rule that instructs the model not to think or not to reason makes leakage more frequent, so such a rule should be removed. An instruction against the tags should be phrased generally, covering internal or system XML tags as a class, because calling out thinking tags by name is less effective on Claude Opus 5.